`platform_webhook_endpoint_secret_updated` is a Claude Compliance API activity type meaning that the signing secret of a webhook endpoint was rotated. At the moment of rotation, the previous secret was invalidated immediately. The activity, listed by `GET /v1/compliance/activities`, names the affected endpoint in `webhook_endpoint_id` (an ID such as "wep_01HX...") and may also include an optional `workspace_id`.